The `thinking` setting on the Claude API determines whether Claude Opus 4.8 thinks before it responds. For this model, thinking is off by default, and it stays off unless the request explicitly enables adaptive thinking:

```text
thinking: {type: "adaptive"}
```

A Claude Opus 4.8 request that leaves this setting out runs without thinking.